A hardware company's help desk tool answers questions from product manuals using Claude. Support staff keep asking where each answer came from, so the developer added a prompt line begging the model to name its sources, plus a fragile parser to pull them out.

The citations capability in the Claude API addresses that need. Launched on January 23, 2025, citations let Claude provide source attribution for information, meaning that it indicates where a piece of information came from. The same release added two document kinds to the Messages API: plain text documents and custom content documents. The developer can supply the manual text to the Messages API as documents and use citations for attribution, in place of the prompt line and the home-made parser.